Marek's Go tool server worked with Claude for Desktop until he added one debugging line to see when requests arrived. After that, the server stopped working. The line he added was:

```go
fmt.Println("Processing request")
```

His program is a STDIO-based Model Context Protocol (MCP) server, one that runs over standard input and output. In that kind of server, `fmt.Println()` and `fmt.Printf()` must never be used. Both functions write to standard output (stdout), and anything written there corrupts the JSON-RPC messages and breaks the server. The fix is to remove those calls and send the message to stderr instead:

```go
log.Println("Processing request") // defaults to stderr
```

The rule is specific to STDIO-based servers. An HTTP-based MCP server in Go may log to standard output, since that does not interfere with HTTP responses.